**A revised product manual and the Claude cache segments it affects**

A hardware vendor publishes a revised manual, and its support bot must use the new text. If the manual sits in its own `system` text block behind the cached instructions, the swap spares both the cached tools and the cached instructions. The chat history comes later in the prompt, so its cache is invalidated along with the manual's. Claude prompt caching calls the manual's segment the RAG context cache, marked with `cache_control`. During a conversation on models with preserved thinking, the revision belongs in a new message, since edits can trigger a 400 error when thinking blocks are returned.

```python
def build_system(manual_text):
    return [
        {"type": "text", "text": "Support rules...", "cache_control": {"type": "ephemeral"}},
        {"type": "text", "text": manual_text, "cache_control": {"type": "ephemeral"}},
    ]
```